**Q: What does `connector_domain_guard_enabled` mean? It also doesn't show up with one of my keys.**

It is the Compliance API's report of the admin setting "Restrict verified-domain connectors to your enterprise". When true, only the enterprise's Claude accounts can connect a service by signing in to it with an email address on a verified domain. The restriction applies to supported connectors.

The missing value has a likely explanation. In `GET /v1/compliance/organizations/{organization_id}/settings`, this setting describes the whole parent organization, so it is returned only to API keys that are not restricted to a single organization. It is also true only while the parent organization has a verified domain.